In code review at a home brewing recipe generator, a teammate spots a shortcut: the script that lists what Anthropic staff opened assumes that every item is a chat message and never checks. Is that safe?

It holds today, but it may not hold later. In Claude Platform's Access Transparency, each `anthropic_access` event on the Compliance API Activity Feed describes the viewed content in `resource_details`:

```json
{ "resource_details": { "type": "message", "id": "msg_1234ABCD" } }
```

The `type` key is an enum whose single current value is `message`, and it is extensible to future resource types. The `id` key identifies the accessed content and is either a string or null. Two small changes fix the script: branch on `resource_details.type` with a fallback for values other than `message`, and check `resource_details.id` for null before using it.